**Which half of a mount do I edit when leaving 0.15.0?**

*Docker Compose upgrade of self-hosted Claude Managed Agents from 0.15.0. I added this mount myself: `/srv/cma-onprem/extra:/etc/cma-onprem/extra`. What should it become?*

Change only the container path, which comes after the first colon:

```yaml
volumes:
  - /srv/cma-onprem/extra:/etc/cma-server/extra
```

The host path before the colon stays, old name and all. Rename it and Docker mounts an empty directory.

For upgrades from 0.15.0 or earlier with your own Compose files or mounts, `/etc/cma-onprem/` becomes `/etc/cma-server/` and `/run/cma-onprem/` becomes `/run/cma-server/`. Update those container paths in the new `.env`, `compose.config.yaml`, and Compose files, or the server can't find your files.